**Asked by a developer who expected a form**

*I figured the Claude OAuth buttons were form submit buttons that style themselves. What element are they really, and is the HTML all I need?*

They are links. Anthropic's two samples for Claude Platform OAuth (beta), `sign-in-with-claude.html` and `link-your-claude-organization.html`, each use an `<a>` element with the `claude-button` class:

```html
<a class="claude-button" href="/auth/claude">
  <!-- Claude logo SVG -->
  Sign in with Claude
</a>
```

The HTML is only half of it. Both samples also need the Claude button CSS, a `<style>` block that defines `.claude-button` and goes in your page's `<head>`. If your Content Security Policy doesn't allow inline styles, put those rules in your style sheet instead.